**Will the channel's `removed` block also protect its Claude Tag Bundle attachments?**

I've written one for the Slack channel and assumed that it covers everything hanging off it.

**Answer:** Each attachment needs a block of its own. In Anthropic's Terraform provider, `anthropic_beta_claude_tag_bundle_target` is the resource that attaches a Claude Tag Bundle, and destroying one detaches the Bundle. When you stop managing a channel, replace every such resource that you want to keep with a `removed` block that sets `destroy = false`. For an attachment labeled `incidents`:

```hcl
removed {
  from = anthropic_beta_claude_tag_bundle_target.incidents

  lifecycle {
    destroy = false
  }
}
```

With those blocks and the channel's block in place, run `terraform apply`. The underlying Claude Tag API is in beta for Claude Enterprise organizations only.